How much work a model newer than the server's release takes on self-hosted Claude Managed Agents depends on where model calls go. The Claude API and Amazon Bedrock usually take none. Claude Models on Google Cloud (Google managed) and Microsoft Foundry need the model added to `model_id_overrides`, while a model gateway that you run needs it added to `model_map`. Any edited setting calls for a restart of the servers. To see which case applies, read `inference.provider`, whose values are `anthropic`, `bedrock`, `vertex`, `foundry` and `gateway` in that same order.